**Design note: adopting Claude Managed Agents for a polyglot repository**

**Goal.** An agent builds and fixes code across our Go, Rust, Java, PHP and C++ services.

**Feature status.** Claude Managed Agents is in beta, and its beta header is `managed-agents-2026-04-01`. The beta covers the Claude API, Claude Platform on AWS, and Claude Models on Google Cloud (Anthropic managed). We plan to use the Claude API.

**Environment choice.** We select a `cloud` environment. Its sandbox is an isolated Linux container on Anthropic's infrastructure, with software that the agent can use without installing it first. With a self-hosted sandbox, the toolchain would be whatever our own worker provided.

**Toolchain match.** Every service maps to something already in the cloud sandbox:

- The Go service uses Go 1.27 and Go modules.
- The Rust service uses the stable rustup toolchain and Cargo.
- The Java service builds on OpenJDK 21 with Gradle, and Maven is also installed.
- The PHP service runs on 8.3 with Composer.
- The C++ library compiles with GCC 13 or Clang, driven by make, CMake or Ninja.

**Transcript handling.** Sessions hold state, and a session's transcript remains stored until we delete it, so cleanup is an action we take ourselves. Zero data retention (ZDR) does not apply to Managed Agents in this setup. The only exception is self-hosted Managed Agents under Legacy ZDR, which does not cover a `cloud` environment.